On a whiteboard at a podcast-transcript cleanup startup sit nine ideas for spending less on the Claude API, listed in the order people shouted them. Nobody knows which to try first.

The list sorts into two kinds of lever. "Free wins" lower what the startup pays without lowering output quality: prompt caching, input-token hygiene, loop hygiene, output-token hygiene and batch processing. "Tradeoffs" exchange cost for intelligence: budgets, effort, model choice and multi-model architectures.

The order is fixed. Free wins go first, and caching stays on for good. Tradeoffs go last, since each alters what the model can do and overshooting costs quality. So the team marks each whiteboard item as one kind or the other, works through every free win, and only afterward tests tradeoffs one at a time against an eval.